**After I delete a session in self-hosted Claude Managed Agents, is there anything left that ties the model's replies to the people who used it?**

Yes, for a while. The server keeps a record of every model reply, and that record outlasts the session's deletion. The default period is 45 days. It exists so that an administrator can start from a reply and find the session and the people behind it.

No conversation content is in the record. What it holds is IDs and, if you use single sign-on, people's identifiers, which can be email addresses. Setting `store.model_request_retention_days` to `0` stops these records and permanently deletes them from the database, after which the server can't find the session behind a reply.